**Can I ask for `offline_access` on its own for a Claude billing connection?**

*My idea: one approval for billing, and a separate small request just for long-lived access.*

That split isn't allowed. In Claude Platform OAuth (currently a beta), a billing connection accepts `offline_access` only when it's sent together with `billing:attribution`, the scope that lets you bill a customer's Claude organization for Claude API requests they direct. Put both in one `scope` value:

```text
billing:attribution offline_access
```

What `offline_access` adds is a refresh token, which your app can trade for a new access token. Asking is only half of it, though: the token endpoint includes `refresh_token` in its response only if the customer approved `offline_access`. Without that approval, the field is missing.